**Claude Cowork: first-time setup**

Anthropic's Claude Cowork product guide lists three things to do the first time a user opens Claude Cowork. First, connect apps by authenticating the MCP connectors used most, such as Slack or Gmail. Second, review the permissions model, which can be adjusted for each chat or in settings. Third, grant folder access so that Claude Cowork can see files; the guide marks this last step as optional.